**Worked example: opening and billing a matter with Referent**

Suppose a law firm adds Referent, the Claude marketplace plugin whose listing calls it a "Legal AI Native CRM for law firms." The plugin connects Claude to the firm's Referent workspace over MCP (the Model Context Protocol). It includes a connector named Referent, which connects to mcp.referent.law, and the four skills billing-prep, matter-brief, matter-intake, and time-entry. This example follows two of them, one at the start of an engagement and one at invoicing.

**A new client arrives.** A lawyer asks Claude to run intake for the client and for the client's first matter, meaning the case or engagement that the firm will handle. The matter-intake skill covers both new client and new matter intake in Referent. Its work includes a conflicts check, party capture, and the scope and fee terms. It also opens the matter and prepares an engagement letter, which is then the lawyer's to sign.

**An invoice is coming due.** Later, with work done on the matter, the lawyer wants to look over the charges before the client receives an invoice. The billing-prep skill assembles a pre-bill, a draft of the bill, in Referent and reviews it. It collects time that has not yet been billed together with disbursements, which are expenses paid on the client's behalf. It audits the narratives that describe the work, and it flags candidates for write-off, amounts that the firm might choose not to charge.